Domain claiming is what brings people on a company's email domain inside its Claude Enterprise organization. Until the domain is claimed, those people can sign up outside the organization, where none of its controls reach them. Employees may also have created non-Enterprise Claude accounts with a work email before the organization existed in Claude. Those accounts, and everything done in them, remain outside the organization until the claim is made. Claiming cannot be reversed once turned on.